A maintainer dislikes how the Anthropic Terraform provider writes the identifiers of one kind of resource and proposes a cleaner format. It looks cosmetic, and she asks a reviewer what could go wrong.

According to REVIEW.md in anthropics/terraform-provider-anthropic, two things can. A changed `id` format makes `Read` miss the resource. The resource then falls out of state, the record Terraform keeps for the user, and is created a second time. Separately, a changed import ID format breaks `import` blocks and runbooks.

REVIEW.md places both under the breaking class "existing state no longer reads, or reads as something else". The reviewer therefore treats either format change as a breaking change, which the file says to report as a blocking finding at the highest severity (Important, fix before merge), one finding per break.